**If I change my agent's prompt and run `ant apply` a second time, do I get a duplicate agent?** *I assumed every run creates from scratch.*

No, provided the lockfile from the earlier run is there. `ant apply` (`ant` CLI 1.30.0 or later) manages Claude API resources in four steps: describe each resource in a file, run the command, approve the plan it shows, and commit the `claude-lock.json` it writes. That lockfile records the ID of the resource each file created, so the next run updates the same resource instead of creating a new one.

To change the prompt, edit the file and repeat the command:

```bash
ant apply agents/summarizer.md
```

The plan now lists an update where the first run listed a create.